**Installing new CA files with an undo**

Katarzyna is on call and must put new certificate files on the VM that proxies Claude Code sessions. She wants a fast way to reverse the change if it fails.

For Claude Code's self-hosted Agent Proxy on a VM, she waits until every runner trusts the new certificate authority (CA). As root, she then copies that CA's new files into `/etc/agent-proxy`. For a serving CA, run from the new folder, the copy looks like this:

```bash
cp -a --backup=simple --suffix=-old serving-ca.crt tls.crt tls.key /etc/agent-proxy
```

Each old file is kept with `-old` added to its name. She runs the copy once, because a second run overwrites those backups. Next she restarts the proxy and repeats its startup checks.

To go back, she renames each `-old` file over the new one and restarts the proxy again. Afterward she deletes the new folder, which still contains private keys.